**Briefing: Reported Results from Bito's Claude-Powered Tools**

**Subject.** Bito builds AI agents with Claude for writing, reviewing and shipping code. Anthropic's Claude Platform case study on the company puts their reach at over 100,000 developers worldwide.

**Speed and quality.** Bito CEO Amar Goel, drawing on feedback from companies like PubMatic, Gainsight and Privado, said: "Bito's AI tooling boosts pull request cycles to be 89% faster — 1/10th the time from open to merge — with 34% fewer regressions." A pull request cycle here is the span from opening a proposed code change to merging it. These figures are Goel's account of customer feedback.

**Money and time.** Teams using the tools reported a "$14 return per $1 spent on AI developer tooling," according to the case study. They also recovered "1 full work day per sprint," time that had previously gone to tedious review processes.

**A named customer.** On-Board Data Systems (OBDS) develops aircraft software. The case study reports that during OBDS's first month with Bito, its engineering teams found 473 issues in 136,500 lines of reviewed code. The OBDS team accepted 22% of Bito's suggestions without modification.

**How to attribute the numbers.** The 89% and 34% figures come from Goel and rest on feedback from customers such as the three he cited. The $14 return and the recovered work day are what teams reported. The 473 issues, 136,500 lines and 22% acceptance rate belong to OBDS alone and cover its first month.